A developer at a car-sharing service is writing a setup checklist for a new fleet-status agent. Her draft saves the agent first, sorts out permissions afterward, and gives the tool service's address as a plain `http://` URL on another machine.

Both choices need correcting for self-hosted Claude Managed Agents. The tool service is a Model Context Protocol (MCP) server, and its host must be allowed before the agent is saved. The working order is:

1. Add the exact hostname to `mcp.allowed_hostnames` in the settings file.
2. Apply the change.
3. Add the MCP server's URL to the agent with the MCP connector.

The URL must use HTTPS unless the host is a loopback address. Her service is on another machine and isn't a loopback host, so the URL needs HTTPS. Saving before the host is allowed returns a `400` error.